Three spellings exist for `tool_choice`, the Claude API parameter whose `tool` and `any` types force Claude to call a tool on models that accept forced tool use, such as Claude Opus 5. The Python SDK writes it `tool_choice`, as in `tool_choice={"type": "tool", "name": "get_weather"}`. The Java and PHP SDKs write `toolChoice`, with a lowercase first letter. The C# and Go SDKs write `ToolChoice`, with a capital first letter.